The Claude apps gateway is deployed in three steps. An administrator downloads the Claude Code CLI binary, which contains the gateway. Next, the administrator points `gateway.yaml` at the organization's OpenID Connect (OIDC) issuer and at its upstream credential. The remaining step is registering one OIDC app in the Identity Provider (IdP). Rolling the gateway out to client machines is a separate stage.